Yale School of Public Health is where PopHIVE's public health datasets come from, as the Claude marketplace describes them. A Claude user who needs those Yale datasets can reach them through a marketplace plugin whose listing claims comprehensive access to them. That plugin is called PopHIVE Public Health Data, after the PopHIVE datasets and dashboards it draws on.